A settle event, in Claude Managed Agents, is one of four event types still accepted by a session paused at its budget cap:

- `user.tool_confirmation`
- `user.tool_result`
- `user.custom_tool_result`
- `user.interrupt`

Acceptance does not mean resumption. Sending any of the four leaves the session paused, and an interrupt sent while all threads are at the cap is simply ignored. Only a change to the session's budget restarts the work. Events that start new work are rejected with a 400.